Saved-text entries, each starting with the line `[Text from file <path>]`, carry a connector result that was written to a file during a remote (cloud) session. This occurs in some organizations. In the Compliance API transcript for Claude Enterprise, the `tool_result` block gives the file's path and a short preview, and then ends with one or more of these entries. They are not guaranteed: a result too long to show in the conversation is one case where they can be missing. Saved text also comes with no hash to check.